A pharmacy-shelf label generator has been pinned to a 0.x release of the `anthropic` Python package since it was first written. The team now wants version 1, and a developer plans to bump the number, run the app and fix whatever falls over.

Trial and error is unnecessary, because the incompatibilities are already written down. Going from a 0.x release of the Anthropic Python SDK to v1 involves breaking changes, and the v1 migration guide lists them. It lives on the main branch of the `anthropics/anthropic-sdk-python` repository on GitHub:

https://github.com/anthropics/anthropic-sdk-python/blob/main/MIGRATION.md

The developer can read that list against the label generator's code and schedule the edits before upgrading. The runtime deserves a check too, since the SDK requires Python 3.10 or later.